Before a maintenance restart, Diego wants his Model Context Protocol (MCP) server to tell connected clients that their notification streams are closing on purpose, rather than simply dropping them. MCP version 2026-07-28 defines a message for this: `SubscriptionsListenResultResponse`, the successful JSON-RPC response to a `subscriptions/listen` request. The server sends it when it tears the subscription down gracefully.

For a stream opened by a request with the ID `listen-1`, Diego's shutdown code sends:

```json
{
  "jsonrpc": "2.0",
  "id": "listen-1",
  "result": {
    "resultType": "complete",
    "_meta": {
      "io.modelcontextprotocol/subscriptionId": "listen-1"
    }
  }
}
```

The `result` is a `SubscriptionsListenResult`, and the subscription ID in its `_meta` equals the response's `id`. This response belongs only to a graceful close. When the transport closes abruptly, clients get no response.